An on-call engineer is building a Go terminal assistant that queries service dashboards for Claude and prints the explanation as it is written. He has started a filter to separate readable words from every other event, and wonders whether he needs it.

For printing, the filter is unnecessary with the Anthropic Go SDK's beta streaming tool runner, which builds each message and runs its tool calls. On its events, `event.Delta.Text` is empty unless the event is a text delta, a newly streamed piece of text. Printing an empty string shows nothing, so the field can be printed on every event.

```go
// tools is a []anthropic.BetaTool; params is a BetaMessageNewParams
runner := client.Beta.Messages.NewToolRunnerStreaming(tools, anthropic.BetaToolRunnerParams{BetaMessageNewParams: params, MaxIterations: 5})
for events, err := range runner.AllStreaming(ctx) {
    if err != nil { log.Fatal(err) }
    for event, err := range events {
        if err != nil { log.Fatal(err) }
        fmt.Print(event.Delta.Text) // empty unless the event is a text delta
    }
}
```